**How can I see what Claude did after it used tools?**

*First time wiring up tool use. Claude runs my tools and moves on, and I get little text explaining the results. Did I break something?*

Probably not. Current Claude models, including Claude 4.6 and later models and Claude Haiku 4.5, are less verbose than previous ones. They might leave out the verbal summary after a tool call and go directly to the next action. If you want more visibility into the work, ask for a summary in your prompt:

```text
After completing a task that involves tool use, provide a quick summary of the work you've done.
```

Some models have their own habits here. Claude Fable 5.1 and Claude Fable 5.2, for instance, can write few progress updates during long stretches of tool calls, so look at your model's prompting guide too.